**How to measure and compare a multi-call Claude agent (Python)**

An agent built from subagents makes many API calls per task, and each one costs money. These steps follow the claims agent in the Claude Cookbook's cost optimization guide (August 9, 2026).

**Step 1: Scope each subagent.** Give every Haiku subagent one well-defined task and only the tools it requires; it then runs its own tool loop. Two of the guide's five tasks appear below. `subagent` is the notebook's own helper.

```python
cost, turns, facts = 0.0, 0, []
for task, tools in [
    (
        "Report coverage in force, policy status, inception date, exclusion codes, and excluded drivers.",
        {"get_policy"},
    ),
    (
        "Report the repair estimate total and the payout after deductible.",
        {"lookup_repair_estimate", "calculate_payout"},
    ),
]:
    line, c, _, n = subagent(f"Claim {claim['id']}: {task}", tools)
    cost += c
    turns += n
    facts.append(line)
```

**Step 2: Accumulate.** Each pass adds the subagent's cost `c` and request count `n` to running totals.

**Step 3: Add the orchestrator.** After the Sonnet call that makes the decision returns response `r`, include its cost with the notebook's `usage_cost` helper and count one more request: `cost + usage_cost(r.usage, SONNET)` and `turns + 1`. Pricing the final decision alone would leave out all of the subagent spend.

**Step 4: Repeat the eval.** Because agent loops are nondeterministic, a production evaluation needs enough trials to narrow the error bars until neighboring configurations stop trading places from run to run.

**Step 5: Choose a base for combining levers.** Start from the cheapest configuration that passes the whole eval. In the guide's saved run this was Sonnet at medium effort with auto caching on, which scored 10/10 in both trials at $0.0500 and $0.0494 per task. Local results may differ.